`mcp-proxy` is the proxy inside the Claude Enterprise MCP tunnel stack. Its outbound destination is your own MCP servers, and it connects to them at runtime. No fixed port is listed for this component: the port and protocol are whatever you have configured in your routes, so firewall rules for it follow your route configuration.